Anthropic's Small Business plugin for Claude begins its setup when the user, having installed it, says "get me started". According to the README, the setup takes 15 minutes and does four things. It connects the user's first two tools, proves value with one real run, learns the business, and captures the brand so that every report comes out in the business's colors.